Anthropic's refusal-fallback examples, found under `examples/` in each SDK repository on GitHub other than Rust, demonstrate two approaches. The client-side approach registers middleware. The server-side approach uses the `fallbacks` parameter. A developer working in Python, TypeScript, Java, Go, Ruby, C# or PHP can therefore see both forms written in that language's own syntax, as programs that run.